To learn which pool of self-hosted runners an organization uses by default for Claude Code cloud sessions, call the Compliance API at `GET /v1/compliance/organizations/{organization_id}/settings` and look through the `settings` array. The pool's ID appears as a single string, or as null when no value has been configured. Administrators know this choice as "Default environment", and the entry that reports it is named `claude_code_default_worker_pool_id`.